Staff at a property management office use a maintenance request form that Claude built as an artifact, an interactive page with its own link. They keep leaving the form to ask Claude in another window for help wording their replies to tenants. Beatriz, who made the form, wonders whether putting that help on the page means technical setup, and whose plan the usage would count toward.

She can add Claude to the artifact itself. She asks in the conversation, for example "Add Claude to this artifact so people can draft a reply to each request." People can then use Claude inside the artifact, with nothing to set up.

Each person's use counts toward their own plan, like any other message. When a coworker asks Claude for a draft inside the form, it counts toward the coworker's plan and not toward Beatriz's.